The `inflight` set in a Python webhook handler for self-hosted Claude Managed Agents workers (beta) tracks tasks that are still running work items. A `shutdown()` coroutine, awaited from the host's shutdown hook, cancels each task and waits for all of them with `asyncio.gather`. In-flight items thereby get to upload changed memory files and remove their store directories before the process exits.

```python
import asyncio

inflight: set[asyncio.Task[None]] = set()

async def shutdown() -> None:
    for task in inflight:
        task.cancel()
    await asyncio.gather(*inflight, return_exceptions=True)
```